In one afternoon, Carlos Fernando needs to reach a server saved in his usual list, one defined in a project's config file, a hosted endpoint a partner sent him, and a build he just compiled. He doesn't want to register the last two anywhere first.

`mcpdo connect`, in the experimental `mcpdo` MCP client from `@modelcontextprotocol/inspector`, accepts either the name of a catalog entry or an ad-hoc target:

```bash
mcpdo connect my-server                        # entry in the default catalog
mcpdo connect my-server --config ./mcp.json    # entry in a read-only config file
mcpdo connect https://example.com/mcp          # HTTP/SSE URL, ad hoc
mcpdo connect node build/index.js              # stdio command, ad hoc
```

The catalog is the saved list of servers. For the project file he adds `--config`. For the partner's endpoint he passes the URL, and for his local build he passes the command that starts it.